**Calls that straddle a summary need care**

An async tool call may start before a Claude Messages API conversation is summarized and finish afterward. Removing or altering that call, or the most recent result it had before the summary, risks failing the prefix check used by preserved thinking. A separate risk concerns caching. If Claude's response stops at the summary and the application immediately follows with the call's late result, cached content can be lost starting at that most recent earlier result. The point in question is the `compaction` block created by compaction at a token threshold.